**A gateway alias and the "200K limit isn't enforced" warning in Claude Code**

With `CLAUDE_CODE_DISABLE_1M_CONTEXT=1` set and a model ID unknown to Claude Code, such as an LLM gateway alias, the 200K warning may add `or update to a Claude Code version that recognizes <model>`. That remedy is `claude update`, and it works when the newer version recognizes the ID as a 1M-context model and enforces the cap itself. The warning appears in this case because other configuration defeated enforcement: either the assumed window was raised above 200K with `CLAUDE_CODE_MAX_CONTEXT_TOKENS`, or `CLAUDE_CODE_DISABLE_UNKNOWN_MODEL_WINDOW_ENFORCEMENT=1` is set.